The agent toolset of Claude Managed Agents (beta) is configured in C# through `BetaManagedAgentsAgentToolset20260401Params`, which has two parts. `DefaultConfig` carries defaults such as the `PermissionPolicy`, and `Configs` is a list of settings for individual tools. The finished object goes into the agent's `Tools` list.

```csharp
var toolset = new BetaManagedAgentsAgentToolset20260401Params
{
    DefaultConfig = new() { PermissionPolicy = new BetaManagedAgentsAutoPolicy() },
    Configs = [new BetaManagedAgentsWebSearchToolConfigParams { Enabled = false }],
};
var agent = await client.Beta.Agents.Create(new()
{
    Name = "Coding Assistant",
    Model = new BetaManagedAgentsModelConfigParams { ID = "claude-opus-5-6" },
    System = "You are a helpful coding assistant.",
    Tools = [toolset],
});
```